# Decision guide: filter or group the legacy Messages usage report

**Is this the right endpoint?** `GET /v1/organizations/usage_report/messages` in the Claude API reports an organization's Messages API usage in time buckets, but it is part of the legacy Usage and Cost API. Build anything new on `GET /v1/organizations/analytics/usage` in the Usage and Cost Analytics API. An integration that already depends on the legacy endpoint can be migrated, and the choices below apply while it stays.

**To leave usage out, filter.** Nine optional array parameters restrict what is returned:

- Who made the request: `account_ids[]` (user account IDs), `api_key_ids[]`, `service_account_ids[]`, `workspace_ids[]`.
- How it was served: `models[]`, `context_window[]`, `inference_geos[]`, `service_tiers[]`, `speeds[]`.

**To compare categories, group.** `group_by[]` takes any combination of `account_id`, `api_key_id`, `context_window`, `inference_geo`, `model`, `service_account_id`, `service_tier`, `speed` and `workspace_id`. Grouping lets a bucket hold multiple result items. Any of these fields left ungrouped comes back as `null`.

| Question | Parameter |
|---|---|
| How much usage was on the batch tier? | `service_tiers[]=batch` |
| How does usage split between speeds? | `group_by[]=speed` |
| What came from models with no geo setting? | `inference_geos[]=not_available` |

**Allowed values.** Service tier is one of `"batch"`, `"flex"`, `"flex_discount"`, `"priority"`, `"priority_on_demand"` or `"standard"`. Speed is `"standard"` or `"fast"`. Both lists apply to the filter and to the response field.

Inference geo is `"global"`, `"us"` or `"not_available"`. The reported value is the request's own `inference_geo` parameter when it was set, and otherwise the workspace's `default_inference_geo`. Models that do not support specifying `inference_geo` fall under `"not_available"`.